**Q: No errors in my logs, yet the Claude Opus 5.6 summaries from threshold-triggered compaction end mid-sentence. What am I missing?**

Check `max_tokens` on every request that turns compaction on. When compaction (in beta) fires at a token threshold, a limit that is too low can truncate the summary or drop it entirely, and no error tells you so. Each of those requests needs at least 16,000, or at least 64,000 with streaming at `xhigh` or `max` effort. On-demand compaction works differently: there you put the limit on the request that asks for the summary, and your code should handle the case where the summary is missing.